`builtinBrowserSignInCodesEnabled` is the Claude Desktop boolean key for one-time sign-in codes in the built-in browser, first shipped in v20.10192.0 (2026-12-29). From v20.24353.0 (2027-01-05), in organizations with the Enterprise Admin Console, it followed the One-time sign-in codes switch under **Organization settings > Desktop 3P > Capabilities**. That switch is off until an administrator turns it on.